**Design note: why an MCP tool call can end without finishing**

*Context.* Model Context Protocol proposal SEP-2322 (Multi Round-Trip Requests, created 2026-02-03, status Final, with later changes found only in the current specification) replaces the earlier way of sending server-initiated requests and is a breaking change. Its goal is to let an ephemeral tool, which accumulates no server state, ask for input without a shared storage layer or stateful load balancing.

*Flow.* The exchange has four steps:

1. The client calls the tool.
2. The server returns one response marking the call incomplete. It may contain input requests and request state, and it ends the original request.
3. The client makes a fresh, fully independent tool call that includes its input responses and the request state.
4. The server returns the final tool call result.

*Telling the replies apart.* Steps 2 and 4 both answer `tools/call`, so each result is labelled with a `ResultType`, defined as `"complete" | "input_required" | string`. Step 2 uses `"input_required"`, which says the request is unfinished and the result is an `InputRequiredResult`. Step 4 uses `"complete"`, which says the request succeeded and the final content is present.

*Extensibility.* The open `string` member exists for extensions, which MAY contribute result types of their own. It does not make every string acceptable. The supported values MUST be the core set together with values from supported extensions that are advertised through capabilities, and a client SHOULD regard anything it does not recognize as an invalid protocol response.

*Isolation.* The `inputRequests` and `requestState` fields from step 2 influence only the retry in step 3. A client can list tools or call another tool at the same time, and those requests do not use either field.